A gap in per-request Inference hooks activity in a Claude Enterprise organization's Activity Feed can mean the circuit breaker was tripped, since nothing is logged per request in that state. The feed won't mark an automatic recovery either, because Anthropic records that event in no mode. What documents the window, when the Compliance API is enabled, is the single trip activity, `inference_hooks_circuit_breaker_tripped`, written when sustained AI security server failures stopped enforcement.